`"enabled": false` in a Claude Tag API channel response reports that Claude is turned off. For a Slack channel shared across workspaces in an Enterprise Grid, that value isn't proof. Claude can still be on there when it's turned on for the same channel under another workspace. The API is in beta and available to Claude Enterprise organizations only, and an audit that flags unapproved channels where Claude is on should keep this exception in view.